Candidates on Rachel's remote interview platform plug in headsets mid-call, alter device permissions and join over shaky connections. She wants the web app to notice each of these.

The Zoom Video SDK for Web groups the relevant signals as media events. Its API reference, included in the partner-built Zoom plugin in anthropics/knowledge-work-plugins, lists three. `device-change` fires when a device is added or removed. Because it carries no payload, Rachel rereads the device lists herself, with `client` as the `VideoClient` and `stream` as the media `Stream`:

```typescript
client.on('device-change', () => {
  const mics = stream.getMicList();
  const cameras = stream.getCameraList();
});
```

`device-permission-change` fires when a permission changes and passes `{name, state}`. For connection trouble, `network-quality-change` reports network quality with the payload `{level, type, userId}`, and the `userId` field ties each report to a user.